**Empty dashboard, zero Claude API OpenTelemetry spans. What do I rule out, in order?**

Work through three checks:

1. **Coverage.** The workspace that sends the requests needs a destination that covers it, and that destination must be enabled. A destination tells the API your observability platform's OTLP endpoint and how to authenticate with it.
2. **Timing.** If the destination only just started covering the workspace, wait. Spans from that workspace can take up to a minute to arrive.
3. **Sampling.** Inspect the `traceparent` header on your requests. When its sampled flag is off, the Claude API emits no span for that request, even with a destination in place.